**Q: I manage a security team and I'm curious what Panther's leadership says its AI agents actually do. Which tasks do they handle, and where do they run?**

William Lowe, CEO of the cloud security monitoring platform Panther, names four tasks in Anthropic's case study: "Our AI agents triage alerts, write queries, summarize context, and add compliance-ready comments within the customer's own trusted environment." The work therefore happens in the customer's environment. Lowe says the result is "faster response times, less manual toil, and stronger security outcomes." He also credits Amazon Bedrock and Claude with fundamentally changing how Panther builds and ships AI, letting the company focus on solving customer problems while keeping customer data private and secure.